**My hill-climbing loop keeps chasing the big failure groups. Why does it never get to the little ones?**

I'm improving a Claude-powered app against a fixed eval: run it, analyze failures, change something, rerun. Lots of one-off failures just sit there round after round.

That follows from how the per-round analyzer chooses its target. It is asked for the "single behavior that most often costs the grade", so it works worst-bucket-first, where a bucket is a group of failures sharing a cause. Small buckets that each cost only one or two cases are never the worst one, so the analyzer never reaches them. These many small buckets are called the long tail. They become visible when you pause content changes and spend a round categorizing every remaining train-split failure by root cause.